The `/case-brief` skill of the law-student plugin, in Anthropic's claude-for-legal repository, tells Claude never to brief from memory without flagging it. The condition is a student who supplies only a case name, leaving Claude to brief from what it thinks it knows. In that situation each line Claude is unsure about carries an `[UNCERTAIN]` or `[VERIFY]` tag. The skill adds a warning to the student: "Don't put a brief in your outline unless you've confirmed it against the actual case."